# Claude Code's HIPAA settings file, platform by platform

The settings file in the Claude Code HIPAA settings example (`settings-hipaa.json`, deployed as `managed-settings.json`) governs Claude Code, local sessions in Claude Desktop's Code tab and, by default, Cowork. Its `sandbox` block needs different handling on different platforms.

**Native Windows and WSL1.** The sandbox can't run on either one, so `sandbox.failIfUnavailable` makes Claude Code exit at startup. A Windows organization therefore decides where each copy goes before editing. The terminal runs in WSL2, with the full file inside the distribution. The Code tab and Cowork receive a copy without the `sandbox` block, deployed to `C:\Program Files\ClaudeCode\managed-settings.json`.

**Linux and WSL2.** Both need bubblewrap and socat installed. They also share a path rule: an entry in `sandbox.filesystem.denyWrite` that contains a wildcard is skipped, so paths have to be spelled out.

**Containers without the privileges the sandbox needs.** A dev container is one example. Unlike native Windows, where the failure appears at startup, Claude Code usually still starts in such a container. The failure comes later: while `sandbox.enableWeakerNestedSandbox` is `false`, every sandboxed command fails with a `bwrap` error about mounting `/proc`, and `allowUnsandboxedCommands: false` leaves no fallback. The test is to run a command instead of watching the startup. These containers get their own copy of the file with `sandbox.enableWeakerNestedSandbox` set to `true`, deployed after the administrator has read what the weaker mode gives up.